Diego wants a prompt whenever Claude Code starts a helper agent on a particular model, but he is guessing at what the tool and its inputs are called. For built-in tools such as Agent, a `Tool(param:value)` deny or ask rule is compared with the literal input Claude sends, so guessing is unreliable.

He can watch a real call. In his shell he runs `claude -p` with `stream-json` output and a prompt that calls for the tool:

```bash
claude -p "Use a subagent on Opus to list the test files" --output-format stream-json --verbose
```

In the output he looks for the `tool_use` block whose `name` is the tool he is checking, which is `Agent` here because Claude starts subagents with the Agent tool. That block's `input` holds the parameter names and values. The same method supplies the tool name, parameter names and values for MCP tool rules.